Release notes for a line of smart thermostats are drafted by a tool that uses the Anthropic SDK. In the team's traces, certain Messages API requests have a row from the tool and rows from Claude's servers, while others have the tool's row alone. Which rows go into the token total?

With OpenTelemetry tracing, the SDK records each such request as an `anthropic.messages.create` span of kind `CLIENT`. That span counts only when its request has no API spans. When API spans exist, they supply the figures, and the client span is skipped.

For a request with only the client span, sum `gen_ai.usage.input_tokens` and `gen_ai.usage.output_tokens`. If the Claude API compacted that request's context, add two more attributes from the same span: `anthropic.usage.compaction.input_tokens` and `anthropic.usage.compaction.output_tokens`.